An IT administrator named Tobias supports a design firm that uses Claude for Work, and his brother uses Claude Max at home. Both asked him the same week how to clear out or retitle old chats, and Tobias planned to send them one set of steps.

Anthropic's Privacy Center article on deleting or renaming a conversation applies to consumer products such as Claude Free, Pro and Max, including Claude Code used with accounts on those plans. It fits his brother, who can open a conversation, click its name at the top of the screen and choose "Delete" or "Rename". Commercial products such as Claude for Work and the Anthropic API are covered by separate documentation, so for the design firm Tobias should look up the commercial guidance instead of forwarding the consumer steps.